# How Claude Code reads a permission rule

A permission rule in Claude Code names a tool and optionally narrows it with content. Two shapes are valid, `Tool` and `Tool(content)`, and a rule with content has to end at its closing parenthesis. When a rule in a settings file has trailing text, as in `Bash(ls) x`, or lacks one of its parentheses, Claude Code skips it and reports a "Malformed Tool(content) rule".

Parentheses that appear within the content are ordinary characters. A folder called `Finance (2024)` needs no escaping, and this rule is valid as written:

```text
Edit(./Finance (2024)/**)
```

The tool name is the next thing to get right. Each tool has a canonical name, which the Claude Code tools reference lists, and rules must use that name. A tool can show a different label in the transcript, and a deny rule written with that label isn't applied to the tool.

A rule can have the right shape and a real tool name and still do nothing. File permissions are checked against `Edit` and `Read` rules only, so a `Write`, `NotebookEdit`, `MultiEdit`, or `Glob` rule that carries a path is never consulted. Claude Code looks for these in settings files, in managed settings (the policy an organization deploys), and in `--allowedTools`, `--disallowedTools`, and `--settings` flag values. It warns that the rule "is not matched by file permission checks", keeps the rule, and changes nothing else. One case is exempt from the warning: a `Glob` rule passed in `--allowedTools`.

That limitation concerns path rules. A bare `Write` or `Glob`, with no parentheses and no path, is matched at the tool level, draws no warning, and can stay as it is.